Priya is redesigning the sign-up screen of her company's mobile banking app, and before she sketches anything she wants to see how other products have handled the same problem. She needs a place to look up examples of real interface work.

Mobbin is a platform built for that need. It is used to find UI and UX design references, where UI means the user interface and UX the user experience. Its references cover three kinds of product: mobile apps, web apps and websites. Mobbin's listing in the Claude marketplace sums it up as "Find UI & UX design references" and describes it as the industry standard in UI and UX design references; that ranking is the listing's own claim. Because mobile apps are among the areas it covers, Priya's project falls within its scope, and the same platform would apply if she later moved to the company's website.